# Worked example: a faster task with a slower first output

A developer maintains a streaming chat agent on the Claude API and runs `/claude-api latency-optimize`, asking for a shorter whole-task time. The project has an eval, a timing budget is approved, and the developer gives no instructions on cost per task or quality. Three candidates come up.

**Candidate A: hedged requests.** This lever costs money. The workflow lays the present cost per task beside the increase hedged requests would bring. With the cost question unanswered, the limit is no extra cost per task, and no offsetting savings cover the increase here. Candidate A stays in the report with its price and the label "above your cost limit", plus a note that this limit is the default and not one the developer picked.

**Candidate B: a lower effort level.** Answers can change, so the eval decides. The default bar requires a score no worse than today's, within run-to-run noise. In this example the score falls clearly below that, so B is not kept. Had the developer allowed a quality drop, B would have been judged against the developer's own minimum number, or the eval's passing score if none was given.

**Candidate C: a change that shortens the task but delays the first text.** The developer also watches time to first visible output, since users see the response stream. C improves the main metric while worsening this second one. The assumed tolerance is no worse than today, so C is outside it under the default.

With these numbers on the table, the workflow asks the developer which result to apply. If no reply arrives, none of them is applied.